`Archive`, a method on `client.Beta.Environments` in the Anthropic Go SDK, turns a Claude Managed Agents environment (beta) read-only. An environment is the object that sessions point to with `EnvironmentID`, and sessions that already exist carry on after it is archived. The arguments are the context, the environment ID and an empty `anthropic.BetaEnvironmentArchiveParams{}`.

```go
_, err = client.Beta.Environments.Archive(ctx, environment.ID, anthropic.BetaEnvironmentArchiveParams{})
if err != nil {
    panic(err)
}
```